A product manager at a pet-insurance comparison site sketches an on/off toggle beside each outside service that Claude may call from Slack. He estimates an hour of work, since the team already has code that edits these rules.

That code adjusts which requests a rule matches. Each rule is a domain entry in a Claude Tag Bundle, and its `action` is either `{"type": "allow"}` or `{"type": "block"}`. In the Claude Tag API, a beta open only to Claude Enterprise organizations, an ordinary update can be as small as this Python argument:

```python
match={"methods": ["GET", "HEAD", "OPTIONS", "POST"]}
```

Flipping an entry between the two actions is a different case. Switching from allow to block, or from block to allow, requires more fields in the update than a change to the match alone. The toggle needs its own request, planned and tested separately from the existing edit code.